A museum's collections team is splitting one long Rust file into modules. After the move, the function that sends a loan-exhibition PDF to Claude no longer finds three of its types, and the developer guesses that they all sit at the top level of the crate.

Just one of them is imported from there. Code that uploads a PDF with the Files API in the Anthropic Rust SDK and then asks Claude about it brings in those types with two `use` lines:

```rust
use anthropic::Upload;
use anthropic::types::messages::{ContentBlockParam, DocumentBlockParam};
```

`Upload`, which describes the file to send, comes straight from `anthropic`. The two content block types come from `anthropic::types::messages`. `DocumentBlockParam` points at the uploaded PDF through `DocumentBlockParam::from_file_id(&file.id)`, and `ContentBlockParam` supplies the prompt through `ContentBlockParam::text("Summarize this report.")`. The upload itself goes through `client.files()`, with no beta header.